A student on a capstone project wrote an endpoint that accepts a package of health records in one request. A teammate's test package is labelled "results", and they disagree about whether the endpoint should accept that label.

In FHIR the package is a Bundle and the label is Bundle.type. The fhir-developer-skill, Anthropic's FHIR API guide in the anthropics/healthcare repository, lists nine allowed values:

`document | message | transaction | transaction-response | batch | batch-response | history | searchset | collection`

"results" is not among them, so it is an invalid enum value, and the skill says that such values must return `422 Unprocessable Entity`. The teammate has to pick one of the nine strings as written; `searchset` is one word, while `transaction-response` and `batch-response` carry hyphens. Dropping the label is no way out, because `type` is the one required field of a Bundle in FHIR R4.